Sticky notes cover the monitor of a developer at a farm equipment dealer, each naming one task for rotating the signing authority behind the parts-lookup tools. The Claude Enterprise MCP tunnel uses a certificate authority (CA) and key that the dealer supplied. After preparing, which includes having room under the limit of two CAs, the notes go in this sequence:

1. Print and record the old CA's fingerprint.
2. Create the new CA.
3. Add it to the tunnel with an Owner.
4. Issue a server certificate from it.
5. Check that certificate, then restart or reload the proxy.
6. Move the new `ca.key` into the secrets manager.
7. Test with a tool call.
8. Have an Owner revoke the old CA.

Revoking waits for the test because installs still using a revoked CA fail immediately. Helm installs finish by deleting the old CA's Secret.